csharp-lsp, Anthropic's C# language server plugin for Claude Code, supports files with the `.cs` extension. Its README in the claude-plugins-official repository names `.cs` as the single entry under the heading "Supported Extensions". The code intelligence and diagnostics that the plugin is described as providing are therefore tied to that file type, and no other extension is listed.